**Q: Is the Claude Cookbook's latency notebook a finished solution? Also, I don't follow how the lead and helpers talk to each other. Where's that explained?**

Treat it as starter code. The Python notebook "Multi-agent teams under latency pressure and budgets" presents itself as a starting point for your own experiments with latency incentives, meaning a shared clock plus either a time-matters sentence or a budget on the clock line. These incentives are a newly emerging way to steer Claude: the notebook defaults to `claude-fable-5-1`, and the approach has not been fully tested on Claude Opus 5 and earlier models. For the lead-and-helpers orchestration (the message hub, messaging tools, spawn tools and agent loop), read the Async multi-agent orchestration cookbook, and start there if that shape is unfamiliar.